Agent Skills called through the Claude API execute inside a sandboxed container, the one belonging to the code execution tool. Network access is absent in that container, and packages cannot be installed at runtime. Both limits cover pre-built and custom Skills alike, so a Skill's instructions and scripts should not depend on reaching an outside URL or adding a library mid-task.